A developer at a podcast-hosting company is drafting the columns for a warehouse table of Claude security sign-off history and decides to keep every field that arrives, since storage is cheap.

Some of those fields describe people. On the Security posture page in claude.ai, a sign-off is an attestation, and the Compliance API exposes who made it for Claude Enterprise organizations. Each attestation activity that a person caused in the Activity Feed carries their user ID, their email address at the time, and the request's IP address and user agent. The results endpoint's `attested_by` field gives the attester's user ID, where the endpoint returns it.

These values are personal data, and the copies in the warehouse outlive the person's membership in the organization. One step therefore comes ahead of the first load: tell the people who attest before you collect this data.